**Q: I'm keen to get going, so my plan is to dump my project files into an AI and figure things out as I go. Does Claude Academy's course for scientists suggest doing anything first?**

It does. AI Fluency for Scientists (beta) advises you to do two things before you give an AI your work. Develop a plan for how you will collaborate with it, and decide what data you feel comfortable sharing with it. The course's first part, "Lay the groundwork", is devoted to this step. By the end of it you understand different approaches for collaborating with AI and have rules for what you want to share. Settle those rules first, then hand over the files they allow.